# Questions and answers on the Avanquest PDF API Extension

**What kind of product is it?**
It is a plugin found in the Claude marketplace under claude.com/marketplace/plugins. Technically it is an MCP (Model Context Protocol) server, which supplies tools that Claude can call.

**Which Claude application does the listing name, and what service sits behind the tools?**
The listing describes the server as enabling Claude Desktop to access PDF tools, and those tools are reached via the Avanquest PDF API.

**How does the listing characterize what it offers?**
By the listing's account, the tools are scalable and serve PDF conversion, merging, compression, splitting and "advanced document processing automation."

**What features are named?**
Conversion of PDFs to multiple formats and back comes first. After it the listing names merging and splitting of files, compression, page editing, password protection and watermarking. The final feature is advanced analysis, applied to four parts of a PDF: tags, forms, signatures and attachments.

**Which tools analyze a PDF or extract from it?**
The analysis and extraction group consists of `pdf_insight`, `pdf_analyze_tag`, `pdf_ocr` and `pdf_document_extract`. OCR is short for optical character recognition.

**Does the extension only analyze signatures, or can it also sign?**
Both appear in the listing. Signatures are among the things the extension analyzes, and the tool list includes `sign_pdf` for signing. Alongside it are `pdf_add_watermark`, `pdf_password_protect` and `pdf_unlock`.